`awsAuthRefresh` is a string that holds a shell command line, which Claude Code runs to refresh the Amazon Bedrock credentials in your `.aws` directory after they fail an STS check:

```json
{
  "awsAuthRefresh": "aws sso login --profile myprofile"
}
```

Any settings file can hold the key: user, project, local, or managed. Its default is unset, so Claude Code doesn't refresh AWS credentials for you until you add it.